A developer who wants to run stateful agent sessions in managed cloud sandboxes has a choice of where to do it. On AWS, both Amazon Bedrock and Claude Platform on AWS offer the capability. On Google Cloud, it comes through Claude Models on Google Cloud (Anthropic managed). It is also offered directly by the first-party Claude API, where its Agents, Sessions, and Environments APIs are beta. The product available through these four routes is Claude Managed Agents.